A sell-side M&A process needs written instructions for prospective buyers: what to put in an initial indication of interest (IOI), how to submit a final bid, and how management meetings will be arranged. Drafting these process letters and bid instructions is the job of a skill that Anthropic publishes on GitHub in anthropics/financial-services. The skill is named process-letter, and it ships inside that repository's Investment Banking plugin.